# Runbook: preparing a key that can delete through the Compliance API

Use this runbook when a Claude Enterprise organization already reads claude.ai content through the Compliance API and now wants to delete some of it.

**1. Look at the key's scopes.** A scope is a permission held by a Compliance Access Key (`sk-ant-api01-...`, created in claude.ai). `read:compliance_user_data` covers retrieval only. Delete chat, Delete file, Delete project document and Delete project all require `delete:compliance_user_data`, which is granted separately from the read scope when the key is created. Admin API keys (`sk-ant-admin01-...`) can't use these endpoints and get 403 Forbidden.

**2. Match the target to its endpoint.** Delete file handles both chat files and project files. A project's plain-text documents go to Delete project document, one document ID per call. Chats and projects each have their own endpoint.

**3. Get explicit authorization for the specific target.** No recovery window exists, so a wrong ID can't be corrected after the call succeeds.

**4. Send the request.** This one permanently removes a chat, all of its messages and any attached files:

```bash
curl --fail-with-body -sS -X DELETE \
  "https://api.anthropic.com/v1/compliance/apps/chats/claude_chat_01H5CWunD7RpVJ5bHa8RCkja" \
  -H "x-api-key: $ANTHROPIC_COMPLIANCE_ACCESS_KEY" \
  -H "anthropic-version: 2026-10-21"
```

The expected reply is:

```json
{
  "id": "claude_chat_01H5CWunD7RpVJ5bHa8RCkja",
  "type": "claude_chat_deleted"
}
```

The other three endpoints take the same `DELETE` method and the same two headers. Only the URL changes.

**5. Account for leftovers.** A permanent delete isn't necessarily a complete one, since related content can remain. For example, Delete project doesn't delete the Cowork scheduled tasks in a classic project.